To see Claude's interface in German instead of English, a user starts with the profile icon, which sits in the lower left corner of the web or desktop app. Clicking it gives access to a section named "Language", where German or any other supported display language can be selected.